**Choosing a credential to update default Claude Code managed settings**

An administrator at a Claude Enterprise organization who wants to change the default Claude Code managed settings through the beta Claude Code Managed Settings API needs a credential with two properties. It must be an Admin API key at the organization level, and it must hold one particular scope. For `POST /v1/organizations/claude_code/managed_settings/rbac_group_default`, that scope is `write:claude_code_managed_settings`. The request also needs the beta header `anthropic-beta: ce-claude-code-managed-settings-2026-10-06`.